A reader who wants the results of a policy sweep at a glance gets them at the top of the report: the date, how many output files were scanned and how many are new since the last sweep, and the counts of REQUIRED and ADVISABLE gaps. Below come four sections, headed REQUIRED updates, ADVISABLE updates, No action needed, and Next steps. This layout belongs to the "Privacy Policy Monitor — Sweep Report" template in the privacy-legal plugin's policy-monitor skill, in the GitHub repository anthropics/claude-for-legal.